For an organization with HIPAA enabled on Claude Platform, the reasoning Claude does before its answer is within the eligible set on `/v1/messages`. What falls outside is one way of displaying activity: the short status line shown while Claude is still thinking. That display feature is called thinking titles, and it is the stated exception to the HIPAA eligibility of thinking.